Listen for three requests from customers of your Claude product. One customer wants safety-monitoring findings reviewed by their team or yours instead of Anthropic's. Another wants a say in who holds their safety data. A third wants to use models that come with a 30-day data retention requirement. These are the situations in which to offer Enterprise Frontier Safeguards (EFS), a customer offering that is in beta and subject to Anthropic's approval.